**Q: I have an MCP server that only lives on our internal network. Is there a Claude Code plugin that lets Claude reach it without me opening firewall ports?**

Yes. The mcp-tunnels plugin, written by Anthropic and kept in the anthropics/claude-plugins-official repository, connects Claude to an MCP server running inside your private network through an Anthropic MCP tunnel. All traffic flows over an outbound-only connection that starts from your side. Because of that design, you open no inbound ports, you do not expose the server publicly, and you do not need IP allowlisting on your origin, meaning the machine or network where the MCP server runs.